Where to find a certificate's expiry date, and what to do ahead of it, differs between Claude Enterprise MCP tunnel setups. What makes the difference is the certificate option: setup token, your own CA (certificate authority), or your own server certificate. Only the server certificate and CA tasks change with that choice. Whichever of the three you picked, you read the connect token's expiry on the tunnel's page in claude.ai and swap in a replacement ahead of that day.